An architecture firm's agent tours a 3D building model. The viewer loads slowly, so early clicks hit a splash screen, and walking forward requires keeping a key pressed for several seconds.

Two members of the computer use toolset (`computer_toolset_20260801`) on the Claude API give Claude Opus 5.5 control over time. `wait` pauses for `duration` seconds before the next action, which suits an application that is still loading. `hold_key` keeps the key or combination in `text` down for `duration` seconds. Each duration is capped at 300 seconds. The application runs both calls in its own environment:

```json
{"type": "tool_use", "id": "toolu_...", "name": "wait", "toolset_name": "computer", "input": {"duration": 20}}
```

```json
{"type": "tool_use", "id": "toolu_...", "name": "hold_key", "toolset_name": "computer", "input": {"text": "w", "duration": 5}}
```